A custom tool that needs several minutes, such as a long build or a heavy report job, can make up most of the wait between a Claude agent's model calls. For a tool that slow, the Claude API lever to reach for is async tools. Before adopting them, check whether the tool causes side effects or has to run in a certain order, because safe handling of the tool's output is needed in those cases.